**Taking stock across several business units**

Priya administers IT for a company whose divisions each have their own Claude organization beneath one parent. Her manager has asked what pages, sites and documents those divisions have produced with Claude, and she would rather not email every team.

The List Code Artifacts endpoint in Anthropic's Compliance API answers this:

```
GET /v1/compliance/apps/code/artifacts
```

It lists Artifacts owned by organizations under the parent organization. An Artifact is a page or site from a Claude product such as Claude Code, chat or Cowork, or a document made from a built-in type such as Claude Docs, Slides or Design. Because the listing's scope is the organizations beneath the parent, it matches the way Priya's company is arranged. The `artifact_type` field on the `ArtifactListResponse` object tells her what kind of item each one is.